The privilege-log-review skill, part of the litigation-legal plugin in Anthropic's claude-for-legal GitHub repository, performs a first-pass review of a privilege log and assigns every entry one of three states. An entry that is confidently privileged gets ✅, keeps its designation and carries no flag. An uncertain entry gets ✅ + ⚠️, meaning the designation stays and a flag is added for the attorney. An entry that is confidently not privileged gets ❌, which recommends removing the designation and records the assessment behind that recommendation.